Existing endpoints of Claude API organization webhooks (beta) aren't re-encrypted when a customer-managed encryption key takes effect on the default workspace. Each of an older endpoint's `name`, `description`, and signing secret remains under Anthropic's key until a request encrypts it, and no field tells you which key protects a value. Two requests complete the move: an update, which covers `name` and `description`, and a secret replacement, which covers the signing secret.